Claude Fable 5 and Claude Fable 5.2 each have their own announcement page on Claude Platform, and each page also covers the matching Claude Mythos model. Introducing Claude Fable 5, at `https://platform.claude.com/docs/en/about-claude/models/introducing-claude-fable-5.md`, gives capabilities, API changes and availability stages for Claude Fable 5 and Claude Mythos 5. What's New in Claude Fable 5.2, at `https://platform.claude.com/docs/en/models/fable-5-2/whats-new-fable-5-2.md`, gives capabilities, API changes and availability for Claude Fable 5.2 and Claude Mythos 5.2.